**Moving from cURL to an SDK: headers you can drop**

With cURL, each Claude Admin API request for Enterprise Frontier Safeguards (EFS, in beta) customer-owned storage spells out `anthropic-version: 2026-10-21` and an `authorization: Bearer` header holding the access token. After rewriting those calls in Go, Java, PHP, Ruby or Rust, that manual work goes away. Once the `org:admin` token is in `ANTHROPIC_AUTH_TOKEN` and `ANTHROPIC_API_KEY` is unset, the Anthropic SDK takes care of sending the credential and the `anthropic-version` header.